Is there a model on which charging a customer's Claude organization for your app's usage is out of beta? There isn't: the capability is in beta across all models. A product that moves its Messages API calls on the Claude API from `claude-sonnet-4-6` to `claude-opus-4-8` keeps beta access, because that API supports the feature for all models. It is prerelease software that may change and may not suit production. The feature is Linked billing, offered through Claude Platform OAuth, and requests that send `billing_policy` need the `user-profiles-billing-2026-10-01` beta header.